**As long as each request carries the right user profile ID, Anthropic can match it to my customer on any cloud. Correct?**

Not on Amazon Bedrock or Claude Models on Google Cloud (Google managed). A user profile is how Anthropic tells one end customer's traffic apart from yours and from your other end customers', but on those two platforms the ID alone isn't enough. The AWS account or Google Cloud project sending the requests must also be linked to the Anthropic organization that creates your user profiles. Without that link, Anthropic can't tie the IDs on those requests to your user profiles, so programs that apply to a profile, such as the Cyber Verification Program, don't take effect on them. Weigh the step first, because you can't unlink an account or project yourself and linking can change its access.